**Choosing where Claude Code's security mod sits**

An organization may want one of its own plugins ahead of Claude Code's built-in security mod, or may want the mod absent from its prepend tier, the tier above a person's installed plugins. Both are done by spelling out that tier in full in managed settings. Naming `sec-default@builtin` seats the mod at that position, and leaving the name out omits it. Here an invented plugin comes first and the mod second:

```json
"prependPlugins": ["acme-guard@acme-tools", "sec-default@builtin"]
```

The setting that holds this complete list is `prependPlugins`.